**Did Claude for Government ever get a way to see usage and spend?**

Yes. On Dec 17, 2026, Anthropic's Claude changelog announced that usage and estimated spend views had become available in Claude for Government, the version of Claude offered to government customers. The announcement said that Organization Owners could now see usage and estimated spend, and that they could pull the same figures through the Analytics API. Both the views and the Analytics API were released in beta. The spend figures are described as estimated spend, so the word "estimated" is part of the feature's name in the changelog entry, "Usage and estimated spend views are now available in Claude for Government".